A rule in the Claude Code agent proxy can send a session's allowed outbound requests to a chosen server instead of the host named in each request. That server is called an agent proxy destination. When one is created, the Compliance API adds an entry to the activity feed at `GET /v1/compliance/activities`. The entry is a `CcrAgentProxyDestinationCreated` object, and its `type` value is `ccr_agent_proxy_destination_created`.